Omar is benchmarking two versions of his recruiting agent, one plain and one with a beta feature switched on. He has copied the whole request function twice because the two versions need different client methods.

In the Anthropic Python SDK, requests that pass a `betas` argument go through `client.beta.messages.create`, and other requests use `client.messages.create`. One helper can pick the method by checking the keyword arguments (`MODEL` is his model ID):

```python
def call(messages, **kw):
    create = client.beta.messages.create if "betas" in kw else client.messages.create
    return create(
        model=MODEL,
        max_tokens=2048,
        messages=messages,
        **kw,
    )
```

Calling `call(messages)` takes the standard path. Adding `betas=["context-management-2025-06-27"]`, the beta for context editing, together with a `context_management` argument routes the request through the beta client, and Omar can delete the duplicate function.